**Practice problems: certificates and prerequisites for email in self-hosted Claude Managed Agents**

**Problem 1.** A company runs three self-hosted Claude Managed Agents servers and has upgraded one to a release with risk detection. Is it ready to set up alert email?

*Answer.* No. All three must be upgraded first. After setup, risk detection uses the SMTP server to report new high-risk sessions found by a daily check, and to announce that it paused an agent.

**Problem 2.** On Docker Compose, the SMTP certificate comes from a private certificate authority (CA), and `.env` already sets `SSL_CERT_FILE`. What changes?

*Answer.* Add the CA certificate to the file that the variable names, then restart.

**Problem 3.** Same situation, but `SSL_CERT_FILE` is unset.

*Answer.* Save the certificate as `ca.pem` in the directory of `docker-compose.yml`, run `chmod go+r ca.pem`, and uncomment the mount to `/etc/cma-server/ca.pem`. Repeat the mount in the `volumes:` list of the `cma-server` service if it has one. Put `SSL_CERT_FILE=/etc/cma-server/ca.pem` in `.env` and restart.

**Problem 4.** The stack from Problem 3 is upgraded. What must happen before the new stack starts?

*Answer.* Copy `ca.pem` over and make the `docker-compose.yml` edits again. This applies to every upgrade.

**Problem 5.** On Kubernetes, `server.trustedCA.configMapName` names an existing ConfigMap. Should you create a new one for the mail CA?

*Answer.* No. Add the certificate to that ConfigMap's `ca.pem`, since other connections can use it. Only when the value is unset do you run `kubectl -n cma-server create configmap cma-trusted-ca --from-file=ca.pem` and set it to `cma-trusted-ca`. A restart follows, and it fails any check then running.